Certificates, invoices, ad creatives, carousels, reels and OG (Open Graph) images are all things Claude can produce by filling a template with a user's data. Where a template still has to be made, Claude can start from a brief, create a studio template and refine it, and interactive inline previews show the design. These abilities come from the Orshot connector in the Claude marketplace, which gives Claude access to Orshot's template and rendering features.